A voice-driven cooking coach streams replies from `claude-sonnet-5-5` and retries refusals on another model. To guess whether a retry earned its discount, the developer compares invoices by hand and keeps one flag for the whole conversation.

The Claude API reports this directly. With fallback credit, a beta that spares a retried request from paying to cache the conversation twice, the outcome of a redemption is the `usage.fallback_credit` object. Of the four betas that enable the token fields, only `fallback-credit-2026-07-01` provides it.

In a stream, the object shows up twice: first in the `message_start` event and again in the final `message_delta`. It describes only the response that carries it, not earlier or later turns. The coach should therefore log `usage.fallback_credit` for each response and drop the conversation-wide flag.